A cleaning service owner has had enough of vague alerts like "timesheet issue detected." She wants to know who is involved and how much money is at stake.

Under the anomaly rules of the payroll-prep skill in Anthropic's Small Business plugin, every flag has four parts. Who is the person's name. When is the specific date or shift. What gives both numbers where two numbers exist. What it costs is the dollar impact, included when it can be computed honestly.

The rules give reasons: a flag without a name and date is noise, and one without a dollar figure is hard to prioritize. They also hold that an invented dollar figure is worse than no flag at all. When one of her cleaners has no clock-out, the hours are unknown, so Claude says the cost is unknown as well.